The self-reflection exercise in Claude Academy's AI Fluency for Students course takes an estimated 5 minutes and is done before engaging with AI. It covers three areas: academic context, learning style and challenges, and AI experience and goals. The reflection prepares learners to create a personal learning context document, a reusable record of their context and goals for future AI collaborations.